`SubagentHandback`, the Claude Code tool that delivers a subagent's report, can be stopped by a `PreToolUse` hook that returns `"deny"`. Claude Code then tells the subagent, up to three times, that its report wasn't delivered and that it should call the tool again. If the hook keeps denying, the subagent ends without delivering a report through this tool, and the conversation that was waiting on it receives a note saying so.